Ingrid, an Owner on her company's Claude Team plan, gets a message from a developer. He is trying to see the company dashboard inside his integration's panel, and he mentions that his message box asks him to pick **Chat** or **Cowork**.

That choice means his account doesn't have the unified Claude experience, which combines chat and Cowork. Testing a website embedded in an MCP App through a custom connector (one added to Claude by URL) is done in Claude on the web, in a conversation with that experience.

On Team and Enterprise plans, an Owner or Primary Owner controls it. Ingrid opens **Organization settings > Capabilities** and uses the **Chat and Cowork unified** setting. She also tells the developer that embedded sites for custom connectors reach only a limited set of organizations, and not every conversation.